**Is the session viewer limited to certain models?**

*Some of our agents run on `claude-haiku-4-5-20251001`, others on `claude-opus-5-6`. Will both appear in the viewer? And is it GA yet?*

Both will. The session viewer, the Claude Console page for inspecting what a Claude Managed Agents session did, covers all models. It is not generally available: its status is beta on every model, on the Claude API and on Claude Platform on AWS alike.

It is always on for Managed Agents, so there is no switch to flip per model or per agent. Your API requests to Managed Agents do need the beta header `managed-agents-2026-04-01`. Access to the viewer itself is limited to Developers and Admins, who open it from the Sessions page at `platform.claude.com/sessions`.